**Background compaction models on Amazon Bedrock (bedrock-runtime)**

Background compaction requests a summary while the conversation continues and swaps it in on arrival. On Amazon Bedrock (bedrock-runtime) it is in beta, uses `compact-2026-09-04`, is reached through the InvokeModel API, and supports:

- Claude Fable 5.2, Fable 5.1, Fable 5
- Claude Mythos 5.2, Mythos 5.1
- Claude Opus 5.6, Opus 5.5, Opus 5, Opus 4.8, Opus 4.7, Opus 4.6
- Claude Sonnet 5.6, Sonnet 5.5, Sonnet 5, Sonnet 4.6
- Claude Haiku 5.5

Claude Mythos 5 and Mythos Preview are not on this list.